**The `new-component` example skill**

`new-component` is an example custom skill in the skills reference of the claude-code-setup plugin (anthropics/claude-plugins-official). It scaffolds a new React component along with tests and a Storybook story, drawing on three files in a `templates/` folder:

```
.claude/skills/new-component/
├── SKILL.md
└── templates/
    ├── component.tsx.template
    ├── component.test.tsx.template
    └── component.stories.tsx.template
```

Its SKILL.md tells Claude to replace `{{ComponentName}}` with the PascalCase name and `{{component-name}}` with the kebab-case name. The frontmatter includes `disable-model-invocation: true`, which restricts invocation to the user.